**Q: `sync_status` is null on our marketplace of uploaded Plugins. That's expected, right?**

Right. In the Anthropic Terraform provider's `anthropic_beta_plugin_marketplace` data source, `sync_status` is null until a synchronization is first attempted. It is therefore always null for a `manual` plugin marketplace, the kind whose Plugins are uploaded rather than synchronized from a connected Git repository.

Once a synchronization has been attempted, `sync_status` gives the outcome of the most recent one. The named values are `success`, `in_progress`, `failed_content`, `failed_transient`, `failed_auth` and `failed_limits`. A value that the API does not yet name is returned as stored.